**`/login` in Claude Code's sign-in failure messages**

`/login` is the command that Claude Code's sign-in failure messages tell you to run. It is named in `OAuth token refresh failed — run /login to re-authenticate`, `JWT refresh failed: no OAuth token — run /login` and `OAuth token unavailable — run /login to restore Remote Control`. Two messages add a second command for Remote Control: `Claude.ai login was rejected — run /login, then /remote-control` and `Signed out of Claude — run /login, then /remote-control`. Claude Code classes all five as authentication errors.